**My SMTP password has an apostrophe in it. How should I quote it in `.env` for self-hosted Claude Managed Agents on Docker Compose?**

Wrap the value in single quotes, and write each single quote inside the password as `\'`. The basic form in `.env` is:

```text
CMA_MAIL__PASSWORD='your-password'
```

For a password such as `it's-mine`, the line becomes:

```text
CMA_MAIL__PASSWORD='it\'s-mine'
```

Two patterns aren't allowed on Docker Compose: the password can't have a backslash at the end, and it can't have a backslash right before a single quote. If yours contains either, use a different password for the SMTP account. Restart the self-hosted Claude Managed Agents server afterward to apply the value.